**Why some skills get extra handling in Claude Code**

Where a skill came from decides which rules Claude Code applies to it. A `SKILL.md` that someone wrote on the session's machine and stored in a local skills location, like a project's `.claude/skills/` folder, is simply read from there. A skill enabled on claude.ai arrives differently: Claude Code downloads it from the account. Those downloaded skills are subject to additional rules that locally stored skills are not, and Claude Code refers to them as synced skills.